Java tools that lose network access in the Claude Code sandbox have a specific fix: reinstall the sandbox runtime package using `--prefix ~/.npm-global`. The advice accompanies a change in Claude Code 2.1.345, in which the sandbox began searching your PATH to find that package, whose full name is `@anthropic-ai/sandbox-runtime`.